A permission mode in Claude Code determines which actions Claude may take during a session without first asking you. How you change it depends on where you work: in the CLI, press Shift+Tab; in VS Code, use the mode indicator; in the Desktop app, use the mode selector. The choice isn't fixed when the session begins, because a session that is already running can be moved to a different permission mode at any time.